A 400 error comes back from the Claude API when a request uses a thinking type that the newly chosen model doesn't accept. Earlier reasoning can also be dropped in the move, and greater capability in the new model is no guarantee against that. Claude Opus 5.5, for instance, can't read thinking blocks from Claude Fable 5.1. Confirming the thinking setting and looking up both models are two steps in planning a model switch under preserved thinking.